**Telling creations, edits and deletions apart in memory history**

Every version in a memory store's history is labeled with one of three kinds of change. A memory's lineage opens with `created`. An update to its text (`content`), its location (`path`) or both is `modified`, a label that also covers agent writes made through the filesystem mount. A removal is `deleted`. To list only removals with the Claude API's beta List Memory Versions endpoint, send:

```
GET /v1/memory_stores/{memory_store_id}/memory_versions?operation=deleted
```

Both the field on the version and the filter are called `operation`.